# Lab exercise: a first accumulated stream in PHP

**Goal.** Stream a response from `claude-opus-5-6` through the Claude API with the Anthropic PHP SDK, and end up holding one complete message object.

**Step 1. Check the package.** The calls in this lab use named parameters, which need SDK v0.5.0 or later. If the project is on v0.4.0 or something older, where the method took one `$params` array, step 2 fails with `Unknown named parameter $model`. Upgrade first:

```
composer require "anthropic-ai/sdk"
```

**Step 2. Open the stream.** The streaming method is `createStream` on `$client->messages`. What it hands back is a stream of events that `foreach` can iterate.

```php
$stream = $client->messages->createStream(
    model: 'claude-opus-5-6',
    maxTokens: 64000,
    messages: [['role' => 'user', 'content' => 'Describe how tides work']],
);
```

**Step 3. Feed the events to an accumulator.** `MessageAccumulator` is the SDK class that builds the final message out of events. Create it before the loop and pass it every event.

```php
use Anthropic\Lib\Streaming\MessageAccumulator;

$accumulator = MessageAccumulator::forMessages();
foreach ($stream as $event) {
    $accumulator->accumulate($event);
}
```

**Step 4. Guard, then read.** A stream that ended early leaves `isComplete()` false. Put the guard before the call to `message()`.

```php
if (!$accumulator->isComplete()) {
    throw new RuntimeException('The stream ended early');
}
$message = $accumulator->message();
```

**Review question.** In which order do `accumulate()`, `message()` and `isComplete()` run? `accumulate()` runs once per event inside the loop, `isComplete()` runs after the loop, and `message()` runs last.